A developer adding a polling loop to the Anthropic SDK for Go needs to pause between attempts, pass results to another goroutine and run some cleanup even after the caller gives up.

The `REVIEW.md` of anthropics/anthropic-sdk-go sets rules for each step. In non-test code, `time.Sleep` or a channel send outside a `select` is reported as Important. Waiting uses a timer in a `select` that also has `case <-ctx.Done()`, and a channel send goes in a `select` with `ctx.Done()` too:

```go
select {
case ch <- v:
case <-ctx.Done():
}
```

For the cleanup, she should not reach for `context.Background()` or `context.TODO()`, because either one in a function that has a `ctx` is also flagged. Work that must outlive cancellation uses `context.WithoutCancel(ctx)`.